# How to fetch one Claude Tag Slack channel with curl

The Claude API has a beta organization endpoint called Get Slack Channel. It reads a single Slack channel that has been set up for Claude Tag and returns the channel together with its settings. The route is `GET /v1/organizations/claude_tag/slack_channels/{id}`.

**Step 1: Have the identifier ready.** The path has one parameter, `id`. It is a string that identifies the channel, and it begins with `slch_`. Store it in a shell variable named `ID`.

**Step 2: Put your API key in the environment.** The request below reads the key from `ANTHROPIC_API_KEY` and sends it as a Bearer token in the `Authorization` header.

**Step 3: Send the request.**

```bash
curl https://api.anthropic.com/v1/organizations/claude_tag/slack_channels/$ID \
    -H 'anthropic-version: 2026-10-21' \
    -H 'anthropic-beta: experimental-claude-tag-2026-10-21' \
    -H "Authorization: Bearer $ANTHROPIC_API_KEY"
```

Two of these headers are listed as optional for the endpoint. `anthropic-version` takes a string, here `2026-10-21`. `anthropic-beta` takes an array of AnthropicBeta values, and Anthropic's sample request supplies one of them, `experimental-claude-tag-2026-10-21`.

**Step 4: Check the reply.** Anthropic's sample 200 response is a JSON object with seven fields at the top level: `id`, `created_at`, `updated_at`, `settings`, `slack`, `sources` and `type`. The `type` field there reads `"slack_channel"`, and both timestamps have the form `"2019-12-27T18:11:19.117Z"`.